**User templates in the Zoom Contact Center API**

User templates are a resource nested under the users path of the Zoom Contact Center API. On `/contact_center/users/templates`, GET lists the templates (`ListUserTemplates`) and POST creates one (`createAUserTemplate`). Each template is then addressed by its `templateId`, where GET reads it, PATCH updates it and DELETE deletes it. The Zoom plugin's inventory places all five operations under the Users tag.

```
GET    /contact_center/users/templates
POST   /contact_center/users/templates
GET    /contact_center/users/templates/{templateId}
PATCH  /contact_center/users/templates/{templateId}
DELETE /contact_center/users/templates/{templateId}
```